**We have a prompt asking Claude Fable 5.2 for an opening line, short updates and a closing recap. Should it go on all our agents, including the unattended ones?**

It is meant for cases where a human is directly in the loop, so reserve it for those. It raised output tokens per task by roughly 20 percent in Anthropic's coding tests.

For interactive agents, you get more updates by pairing it with a harness reminder: a turn-scoped system message (beta, `clear_at: "next_user_message"`, `mid-conversation-system-clear-at-2026-08-21` header) appended after several tool-calling steps with nothing for the user to read. That requires a platform with mid-conversation system messages. Set expectations in your UI accordingly, because Claude Fable 5.2 will still make runs of several tool calls between updates even with both in place.